Setting up Claude Code, seeing it in action and enhancing it with Model Context Protocol (MCP) servers are three topics that a Claude API learner can study on Claude Academy, after an opening lesson on Anthropic apps. These four lessons are inside the course "Building with the Claude API", gathered under the module title "Anthropic apps - Claude Code and computer use".